Microsoft Foundry (hosted on Azure) and Microsoft Foundry (hosted on Anthropic) differ in how many models support on-demand compaction, the Messages API beta that returns a conversation summary when a request sets `compaction`. The Azure-hosted list is the shorter one. It contains no Claude Fable model and no Claude Mythos model, and it also leaves out Claude Opus 5.6, Claude Opus 4.7, Claude Opus 4.6 and Claude Sonnet 4.6, all of which the Anthropic-hosted list includes.